**Tracing agent activity in an Amazon Bedrock session by event type**

To follow what the agent did in a Managed Agents session on Amazon Bedrock, filter the beta List Events endpoint by the relevant group. Messages and thinking are `agent.message` and `agent.thinking`. Tool activity is covered by `agent.tool_use`, `agent.tool_result` and `agent.custom_tool_use`. MCP activity uses `agent.mcp_tool_use`, `agent.mcp_tool_result` and `agent.mcp_elicitation`, the last of which triggers a 400 error on a service without MCP elicitation support. Thread activity has three types: `agent.thread_message_received`, `agent.thread_message_sent` and `agent.thread_context_compacted`.